**Where do the settings for a Claude Enterprise MCP tunnel live?**

*I'm new to MCP tunnels in Claude Enterprise. If I want to change how the part running on our side behaves, what am I actually configuring?*

You configure the tunnel stack, which is the software that you run on a pod or host, through proxy settings and chart values. The proxy is the component that connects to your MCP servers. One example of its behavior is address checking: by default it allows only the RFC 1918 private ranges, and you can allow another range. Chart values are the settings for the Helm chart, which is how you deploy on Kubernetes. The Configuration reference at https://platform.claude.com/docs/en/agents-and-tools/mcp-tunnels/claude-enterprise/configuration covers both the proxy settings and the chart values.